**Default primary and small/fast models on Agent Platform**

Claude Code has two built-in model defaults on Google Cloud's Agent Platform, formerly Vertex AI, and they apply when no pinning variables (the `ANTHROPIC_DEFAULT_*_MODEL` environment variables) are set. The primary model defaults to `claude-opus-5-6`. The small/fast model defaults to `claude-sonnet-5-6`. Versions of Claude Code before v2.1.332 differed: on Agent Platform, both the `sonnet` alias and the small/fast model were Sonnet 4.5.